# Design note: an inventory table of Bedrock memory stores

This note covers a small internal table that mirrors the output of the Claude API's beta List Memory Stores (Amazon Bedrock) endpoint, `GET /anthropic/v1/memory_stores`.

**Primary key.** The table is keyed on `id`, the unique `memstore_...` value that is also what attaches a store to a session. The `resource_arn` field was considered because it never changes, but it is null for any store created without one, which rules it out as a key.

**ARN column.** The column is nullable and 512 characters wide, matching the field's maximum length. It is named `store_arn` to make clear that this Amazon Resource Name identifies the memory store itself. It is not the ARN of an IAM role and should not be used as one.

**Archive status.** Status comes from `archived_at` alone: a date-time means the store was archived at that moment, and null means it hasn't been archived. To see archived stores at all, the sync job sends `include_archived=true`, because the endpoint excludes them by default. Without that parameter, a newly archived store would simply vanish from the listing.

**Last-changed column.** This column mirrors `updated_at`, the time of the store's most recent change. Archiving also sets `updated_at`, on the first archive only. A jump in this column can therefore reflect an archive, so the job reads `archived_at` alongside it before it reports a store as modified.